**Preconditions before I ask the agent for its workflow?**

*Writing a small debug helper for Claude Managed Agents. In which session states should the "print workflow" button be disabled?*

Disable it in three states. A dynamic workflow in Claude Managed Agents (beta) comes only from asking the agent, and you can't get it when the session is archived, when the session has had no workflow run yet, or when a run is still open. A run is open from its `workflow_run.created` event until its `workflow_run.status_ended` event. Outside those states the request can still come up empty, for example if the agent no longer has the workflow after context compaction. Have the helper fall back to the run's events and threads, and note that pressing the button costs a paid turn.